**Planning which codebases an agent will need**

Choose every GitHub repository an agent will touch before you start its session, because the choice cannot be edited afterward. In Claude Managed Agents (beta), you can still look up the repository resources on a live session and give each one a fresh authorization token. Changing which repositories are mounted is different: each `github_repository` resource remains attached until the session's lifetime ends, so you create another session with the list you want.